**Q: Since clicks in Claude's Messages API browser toolset accept element references, I figured I could drag one ref onto another with `left_click_drag`. Will that work?**

It won't. Both ends of a `left_click_drag` must be coordinate targets, so element references such as `"ref_7"` aren't accepted for either one. The action presses at `from`, drags to `target` and releases.

Each of the two fields is a `BrowserCoordinateTarget`, a point in viewport pixels in the same frame as a full-viewport screenshot. Its `x` is measured from the left edge and its `y` from the top edge.

```json
{
  "from": {"type": "coordinate", "x": 100, "y": 200},
  "target": {"type": "coordinate", "x": 400, "y": 200}
}
```

`BrowserLeftClickDragInput` also has an optional `tab_id`.